The `/code-review` command, part of the code-review plugin in anthropics/claude-plugins-official, tells Claude how many lines a code link in an inline pull request comment should cover. The link should provide at least 1 line of context before and at least 1 line after, centered on the line being commented on. In the command's example, a comment about lines 5-6 links to lines 4 through 7, which the command writes as:

```
L4-7
```